**Last step after converting MCP tools in Go?**

*I've got a slice full of them and don't know what to call next.*

Build the tool runner exactly as you would for tools you wrote yourself. In Anthropic's Go SDK, tools converted from a Model Context Protocol (MCP) server with `mcp.NewBetaTool` are collected in an ordinary `[]anthropic.BetaTool`, and that slice is the first argument to the beta runner's constructor:

```go
runner := client.Beta.Messages.NewToolRunner(tools, anthropic.BetaToolRunnerParams{BetaMessageNewParams: params, MaxIterations: 5})
```

`params` is an `anthropic.BetaMessageNewParams` holding your `Model`, `MaxTokens` and `Messages`. From there, `runner.RunToCompletion(context.Background())` runs the conversation until Claude produces a final response. The MCP session behind those tools must remain open until the runner is done.